**Who owns the name decides the fix**

Ask where the existing bucket lives when setup of Enterprise Frontier Safeguards (EFS, beta) customer-owned storage trips over a bucket name. A bucket left in your own AWS account by an earlier Terraform apply lets you keep the name: restore the folder's state, or use `terraform import`. Otherwise, connect again with another name after removing the old entry and, for CloudFormation, the failed stack. Terraform users then apply the dialog's commands for the new entry. That entry in the Claude Console is called a storage destination.